**Q: First project with async tools. My custom tool talks to a flaky vendor API that sometimes never responds. Should I add my own timeout?**

Yes. With async tools in Claude Managed Agents (beta), you set your own time limit for each call that your code answers. When a call reaches that limit, stop the work in your code and send a `user.custom_tool_result` event with `is_error` set to `true`. Its text should say that you stopped the call and whether you know the outcome. The same steps apply when a user asks to cancel the call. The agent might call the tool again afterward, so make a repeated call to the vendor safe.